A Team or Enterprise member who wants Claude to control their screen from the Code tab cannot rely on their own settings alone. An Owner has to enable the capability for the organization under **Organization settings > Capabilities**, an option that some organizations are unable to turn on. The member also needs version v18.33141.0 of Claude Desktop or newer. These are the conditions for computer use, which is in public beta on those two plans.